**What do I need in place before validating TRES balances against DeBank?**

The `tres-asset-balance-validation` skill in the TRES Finance plugin for Claude Code lists three prerequisites. The first is TRES Finance access, authenticated via `get_viewer`. The second is a DeBank API key; the skill says a free key is available at cloud.debank.com. The third is at least one EVM wallet, meaning a `0x...` address, tracked in TRES. Once those are in place, the skill's first step is to call `get_viewer` to confirm the organization name, and only then does it fetch wallets and balances from TRES.